**I usually launch the full eval and patch logging gaps afterward. Any reason to work differently with a brand-new runner for a Claude app?**

Yes: most of those gaps can't be patched. A field that's missing or zero on one row is missing or zero on all N cases, and it usually can't be reconstructed after the full run.

Do one pilot run first, on the full set if that's cheap or on a handful of inputs if it isn't. Before computing anything, open the row the runner wrote instead of trusting the score it printed. `model`, `usage`, the trace file and whichever guardrail fields you chose should all be present and non-trivial. Keep fixing the runner until one row is complete, and only then move toward the full run.